Programmatic tool calling lets Claude call your tools from code in a code execution container. Claude Models on Google Cloud (Anthropic managed) and Microsoft Foundry (hosted on Anthropic) both offer it through the Messages API, with the same models:

- Fable: Claude Fable 5.2, Fable 5.1 and Fable 5
- Mythos: Claude Mythos 5.2, Mythos 5.1 and Mythos 5
- Opus: Claude Opus 5.6, Opus 5.5, Opus 5, Opus 4.8, Opus 4.7, Opus 4.6 and Opus 4.5
- Sonnet: Claude Sonnet 5.6, Sonnet 5.5, Sonnet 5 and Sonnet 4.6
- Haiku: Claude Haiku 5.5